File overlap decides whether two tasks can run side by side in Claude Code. If they share files, they belong in one session and are done in sequence. If they touch different files, each can be given to a separate full Claude Code instance, known as a parallel session. To find out which pieces of the work are independent, the engineer looks at the plan from plan mode.